**Which id goes with which filter**

An id starting with `claude_proj_` identifies a project, one starting with `user_` identifies a user, and one starting with `rbac_group_` identifies an RBAC (role-based access control) group, for which a bare UUID also works. These go to the `project_id`, `user_id` and `rbac_group_id` dimensions respectively. Group matching follows time of usage: holding the group at any moment of a covered UTC day is enough for that day. All three dimensions belong to `filter[]` on List User Activity, the beta Claude API endpoint `GET /v1/organizations/analytics/users`, open to Claude Enterprise organizations with a `read:analytics` key.